Someone who wants Claude Code to read without interruption, but to request approval before every other kind of action, needs a mode where reading is the sole unprompted activity. Under that arrangement the user signs off on everything that is not a read, one prompt at a time. Among Claude Code's six permission modes, the one that behaves this way is called Manual.